A freshly created Linked billing connection (beta, Claude Platform OAuth) isn't always usable the moment the code exchange returns. It can need roughly 10 seconds. A back end that bills the customer during that interval may see its Claude API request refused, and the fix is to resend it once the 10 seconds are over. The code attached to this early refusal is `user_profile_billing_not_authorized`, found in `error.details.error_code` on `/v1/messages`.